**I set the cost limit per task equal to what we pay today. Will I still get two different recommendations?**

You'll get one configuration filling both slots. A measured latency search for a Claude API workload picks the fastest eligible configuration (a model, effort and thinking setting with its changes) twice: once among those costing no more per task than the baseline, and once among everything eligible. Eligibility requires sitting within the cost limit. When that limit is no higher than today's cost, every eligible configuration already costs no more than the baseline, so both picks come from the same pool and land on the same winner. The report should state that one configuration is both results. The two can differ only when the limit is above today's cost.